**Which variable extends background command limits in Claude Code?**

*Q: Unattended Claude Code runs keep stopping my long background builds. Which env var do I bump?*

Pick the one matching the limit you hit. Values are milliseconds.

- 30-minute default: `BASH_DEFAULT_BACKGROUND_TIMEOUT_MS` above `1800000`. It requires v2.1.336 or later and leaves foreground timeouts alone. Going past 2 hours also needs a raised maximum.
- 10-minute default in a `-p` run whose prompt is passed as text: `BASH_DEFAULT_TIMEOUT_MS` above `600000`.
- 2-hour maximum: `BASH_MAX_TIMEOUT_MS` above `7200000`.

For a three-hour default:

```bash
export BASH_DEFAULT_BACKGROUND_TIMEOUT_MS=10800000
export BASH_MAX_TIMEOUT_MS=10800000
```

These apply to background Bash and PowerShell commands. Raising `BASH_DEFAULT_TIMEOUT_MS` or `BASH_MAX_TIMEOUT_MS` changes foreground timeouts as well.